**Q: Can I budget a Claude batch on the assumption that the first request warms the prompt cache and all the rest hit it?**

That would be too optimistic. Prompt caching, which reuses shared prompt content marked with `cache_control`, does work in the Message Batches API, and its discount can stack with the batch discount. Hits are best-effort, however, because batch requests are asynchronous and can be processed concurrently and in any order. The request you listed first isn't guaranteed to run first.

Users typically see hit rates from 30 percent to 98 percent, depending on traffic patterns. To improve the odds, put identical `cache_control` blocks in every request, share as much cached content as possible, and keep requests flowing steadily so entries don't expire after their 5-minute lifetime.